Criminal history is treated as a sensitive topic in an immigration intake under Anthropic's legal-clinic plugin, and the interviewer is to explain the reason for asking. The same list asks about the client's present status and manner of entry, earlier applications, removals and ICE/CBP encounters, conditions in the country that bear on an asylum or withholding claim, and the statuses of family members. It closes on urgency: pending hearings, deadlines and NTAs (notices to appear). These questions form the default immigration list in the `/legal-clinic:client-intake` skill, applied when a law school clinic supplies no template.